**Q: Writing an onboarding guide for engineers who will use Claude Models on Google Cloud (Google managed). Should `ant` be in the list of tools to install?**

**A:** Leave it off for this purpose. The `ant` CLI doesn't support Claude Models on Google Cloud (Google managed), so it can't send requests there.

Your guide can offer two supported routes. The first is the Anthropic client SDK, available for this offering in Python, TypeScript, C#, Go, Java, PHP, Ruby and Rust. The second is cURL, which suits engineers who prefer the terminal: they run `gcloud auth login` or `gcloud init`, then get a token with `gcloud auth print-access-token`.

The command-line tool that does belong on the list is the gcloud CLI, which is required for local development.